`ant: command not found` is the only output from a plumbing-dispatch startup's new GitHub Actions job. The CLI lives on the developer's laptop, and nothing in the job installs it.

An `ubuntu-latest` job can download a fixed release of the `ant` CLI from the `anthropics/anthropic-cli` GitHub releases before it calls `ant apply`, the command that syncs Claude API resources with files:

```yaml
- name: Install the ant CLI
  run: |
    VERSION=2.24.0
    curl -fsSL "https://github.com/anthropics/anthropic-cli/releases/download/v${VERSION}/ant_${VERSION}_linux_amd64.tar.gz" | sudo tar -xz -C /usr/local/bin ant
```

The archive is the Linux amd64 build, and `tar` extracts the `ant` binary into `/usr/local/bin`. `VERSION` pins the release, so an upgrade is a one-line edit. The value 2.24.0 is an example, and `ant apply` needs version 1.30.0 or later.